Sixty-four characters is the upper limit for what an Agent Skill can be called. Only lowercase letters, numbers, and hyphens are allowed within that length, XML tags are ruled out, and so are two reserved words, "Anthropic" and "Claude." These rules, given in Anthropic's January 22, 2026 article on Agent Skills, govern the `name` field in the YAML frontmatter of a skill's SKILL.md file, as in this line:

```
name: brand-style-guidelines
```